To make Claude account login for a product available to any Claude user, the developer publishes the product's OAuth app for review. The earlier work is to configure that app for sign-in and offer an entry point: people can sign in from the product itself or sign up from the developer's connector. These steps deliver Signing in with Claude, which runs on the Claude Platform OAuth beta.